Classes in the Anthropic Java SDK can gain new fields over time, and the SDK aims to make those additions without breaking the applications that use it to call the Claude API. One kind of class cannot meet that aim, since extending it with a field breaks backwards compatibility. That kind is the data class, which is why the SDK leaves it out of its design.